After a package upgrade, a QA engineer finds that one streaming test in her team's chat backend no longer finishes. The test uses a fake server that sends a `message_stop` event and then leaves the response open, and the code waits on `Aggregate()` for the result.

A change in the Anthropic C# SDK explains the symptom. Version 12.56.0 (2026-10-14) changed `Aggregate()` and `CollectAsync` so that they return when the response body ends, not at the `message_stop` event. On that version, seeing `message_stop` is no longer the moment either call hands control back. The fix belongs in the fake server, which should end the response body after its last event. Any other code that assumed these two calls return at `message_stop` needs the same review when moving to 12.56.0.